**Last time I tried delivering `API_FORCE_IDLE_TIMEOUT` via server-managed settings, Claude Code popped up an approval dialog for every value. Still true?**

That was the behavior before Claude Code v2.1.248, when any non-empty value of `API_FORCE_IDLE_TIMEOUT` brought up the security approval dialog. From v2.1.248 on, the decision depends on the value your Team or Enterprise organization delivers.

A truthy value goes through without asking the user, because its only effect is to enable the body idle timeout. A non-empty value that isn't truthy still triggers the dialog in sessions where Claude Code asks users to approve server-managed settings. Developers who remain on a version older than v2.1.248 get the dialog for a truthy value as well.